**How do I make sure Claude Code installs exactly the plugin zip I published and not a changed file?**

Add a `sha256` field to the `archive` plugin source, the marketplace source type for a plugin delivered as a zip. The value is the archive's digest written as 64 hex characters, and uppercase or lowercase are both accepted. When the field is set, Claude Code refuses a download that doesn't match it.

```json
{
  "name": "formatter",
  "source": {
    "source": "archive",
    "url": "https://artifacts.example.com/formatter-2.0.0.zip",
    "sha256": "6bfa50e3d2e00c052b46abe51fff89346ac803e45771f76dcf6df1ab74cca5e1"
  }
}
```

This entry goes in the marketplace's `marketplace.json`. If the zip at that `url` is replaced with different contents, it no longer matches the digest and Claude Code refuses it until you update `sha256`.